**What `/eval-builder` does in Claude Code**

A repository's Git history records bugs that were merged and later fixed. The `/eval-builder` command in Claude Code, which is in public beta, uses that record to test `/code-review`, the command that reviews code changes. It builds an eval, a repeatable test that runs `/code-review` on old pull requests to see whether the review would have caught their bugs. The outcome tells you which past bugs the review misses, and Claude helps you write rules in `REVIEW.md` so that it catches more of them.

A session begins in the terminal. Open Claude Code at the repository root and enter the command at the prompt:

```text
/eval-builder
```

The first run has three steps:

1. **Finding past bugs.** Claude locates pull requests that introduced a bug you fixed afterward and saves them as a test set.
2. **Testing the review.** `/code-review` examines each pull request in the state it had when you merged it, and you see which bugs it catches.
3. **Fixing the gaps.** You add a rule to `REVIEW.md` for the missed bugs, then repeat the test to learn whether the rule helped.

Across the whole workflow, Claude guides you through four activities: building a test set, running an eval, growing the set, and tuning `REVIEW.md`. The work of assembling pull requests carries over, because a later `/eval-builder` run reuses the set you saved.

Code review is not the command's only target. `/eval-builder` can also test a custom classifier for Claude Approvals. The command requires a Claude subscription and Claude Code v2.1.346 or later.